**Is there a way to hand inline agents a smaller set of MCP servers than my main agent has?**

There isn't. In Claude Managed Agents (beta), an inline agent is an unsaved agent defined when work is handed out. Having no definition to trim, it uses the MCP servers and tools of the agent that the session runs. Declaring fewer servers limits only predefined agents, the saved ones you list.

To allow only listed agents, disable `inline_agents` under both `subagents` and `workflows`, and list at least one agent in each. An empty list with inline agents off returns a 400 error.

```json
{
  "multiagent": {
    "type": "multiagent_20261001",
    "subagents": {
      "type": "enabled",
      "inline_agents": { "type": "disabled" },
      "predefined_agents": ["agent_01J8XkN5uT3vHpLqRfWdY2"]
    },
    "workflows": {
      "type": "enabled",
      "inline_agents": { "type": "disabled" },
      "predefined_agents": ["agent_01Lm4cV8yQ2tNs7XbKdR5h"]
    }
  }
}
```

The `multiagent_20261001` type is not available on Amazon Bedrock.